**A 400 error after editing history that contains thinking blocks**

Changing earlier messages and then resending Claude's thinking block, or reusing a block from another conversation, makes that block fail the conversation check in the beta Messages API. By default the whole request is rejected with a 400 error. The alternative is to have the offending blocks removed so the request continues, with every removal listed in `input_transformations`. These two outcomes are the values `"error"` and `"drop_block"` of `prefix_mismatch_behavior`, which is set under `block_binding` in the `thinking` configuration.

```json
"thinking": {
  "type": "adaptive",
  "block_binding": {"prefix_mismatch_behavior": "drop_block"}
}
```